# Effort and speed: two separate controls

Effort is the level of how hard Claude works on a task. Fast mode is a speed option, the alternative to standard speed. The Claude Code 2.1.352 release on December 17, 2026 included changes involving both.

## Setting effort from Slack

Claude Tag gained effort control. A user mentions Claude and includes the command with a level:

```
!effort xhigh
```

The level sets how hard Claude works in that particular thread.

## How effort affects review output

Effort also determines what `/code-review` reports in certain places. In `claude -p` and in VS Code, on Opus 5.5 and Fable running below max effort, the command was changed to hunt for missed bugs and keep minor findings out of view. Either of two flags, `--include-nits` or `--include-pre-existing`, brings hidden findings back. The change was described only for those two surfaces, those two models and effort levels under max.

## Fast mode on Google Cloud

The `/fast` command was extended to Claude Models on Google Cloud (Anthropic managed). Three details define its scope:

- The supported models were Opus 5.5 and the newest Fable.
- Claude Desktop was left out.
- A refusal of fast mode leads to a fallback to standard speed.

A person who wants deeper work in a Slack thread uses `!effort`, while someone on that Google Cloud offering who wants speed uses `/fast`.